**A connector tool capped at "Always ask" on Claude Enterprise plans**

"Always ask" is a cap that keeps a connector tool usable while requiring confirmation. For a member whose role is set to "Custom," a tool capped at this level works and shows a lock icon. The member's personal approval menu offers only "Needs approval" and "Blocked." Claude asks before each call to the tool in chats and in tasks the member starts.